**Why trimming an old result can invalidate Claude's thinking**

An agent might truncate a long test log from several turns ago, or re-encode a screenshot it sent earlier, to save space. Either edit alters content Claude has already received, and so does clearing it in client code. The thinking that follows becomes invalid on Claude models with preserved thinking. Timing avoids the problem: cut the log down or downscale the image ahead of its first appearance in a Claude API request, then leave it unchanged.